**Explain like I'm new: why does "more than one result" matter?**

The count of results decides whether the conversation has to stop. On the Claude Messages API, an ordinary tool call gets a single result, so nothing moves until that result arrives. An async call gets more than one. The first is a `tool_result` block with `status: "running"`, sent right away, and the real outcome follows in a later one. The gap between them is usable time. Suppose a supported model such as Claude Opus 5.6 has started a long integration test. While it runs, Claude can call your other tools, tell the user what's happening, and answer the user's next message.